**Q: My Claude agent books meeting rooms through a tool. Can I race a second copy of a request when the first one is late?**

That technique is a hedged request: the application starts a second attempt when a deadline passes and keeps whichever attempt finishes first. For a task that books rooms, don't use it. Both attempts may carry out the work, so the same booking could be made twice. Hedge Claude API requests only for operations that are safe to run twice. A request that only reads a document and returns a summary is an example, since a duplicate run changes nothing outside the call. Even there the second attempt has a price, because every task that reaches the deadline pays for it, less if the slower attempt is cancelled.